Web tools are off after you install a self-hosted Claude Managed Agents server and need a server setting. Until you set them up, the result depends on how the agent is defined. An agent with the default toolset runs without web tools, and you get no error. An agent that names a web tool and leaves that tool on can't be saved.